`scheduled_time` is the cron-based event type for listeners, the event-driven TypeScript scripts of the email-agent demo in Anthropic's claude-agent-sdk-demos repository. A listener declares this event in its `ListenerConfig`, but the config carries no schedule. The cron expression belongs in the scheduler configuration. The `daily_summary` example only records its schedule in a comment, and that expression, `"0 9 * * *"`, makes it run at 9am.

```typescript
export const config: ListenerConfig = {
  id: "daily_summary",
  name: "Daily Email Summary",
  enabled: true,
  event: "scheduled_time"
  // Schedule with cron: "0 9 * * *" in scheduler configuration
};
```